An operations engineer sees memory climbing on a fleet of tool servers. The code frees resources when a client disconnects, yet some entries live indefinitely while others vanish in the middle of a user's task.

SEP-2567 (created 2026-03-11, status Final), the Model Context Protocol (MCP) proposal that removes sessions, describes this when it answers the garbage-collection objection. The end of a session was never a reliable cleanup signal. Real clients never end the session (those that scope it per app launch), end it constantly (per tool call), or end it at moments unrelated to the conversation, such as a page reload or a network blip. Stateless HTTP servers behind load balancers never see a connection-close at all. The engineer should key state by explicit handles, IDs returned from a `create_*` tool, and clean up with TTL-based expiry, which servers already rely on.